**Multi-turn flow for Claude through the Anthropic API**

The multi-turn conversation flow in the Anthropic API has four steps:

1. Send the initial user message to Claude.
2. Take Claude's response and add it to the message list as an assistant message.
3. Add the follow-up question to the list as another user message.
4. Send the entire conversation history to Claude.

An assistant message is one that holds Claude's own reply. The list lives in the developer's code, because the API does not store messages between requests.